**Found a problem in MCP. Where do I report it?**

That depends on the kind of problem. A vulnerability in the Model Context Protocol (MCP) is reported in private, so keep it out of public issues.

For a bug, a typo or unclear wording in the MCP specification or the MCP docs, open an issue in the specification repository at github.com/modelcontextprotocol/modelcontextprotocol/issues/new/choose.

When the fault is in an MCP SDK or tool, the issue belongs in that SDK's or tool's own repository. Each of them has one in the `modelcontextprotocol` GitHub organization. A confusing sentence in the specification therefore goes to the specification repository, while an SDK bug goes to the repository of that SDK.